**A friendly greeting in the wrong stream**

Oksana's token script prints "Contacting broker…" and then the token. It looks fine in her terminal, but it isn't valid output for Claude Desktop on 3P, where she has configured the script as the credential helper, the executable that supplies the app's inference token.

Claude Desktop runs the helper and reads stdout, which must contain exactly one of two things: a single bare token or a JSON object. No banners, prompts, or log lines may be mixed in. With a bare token, the whole trimmed stdout becomes the bearer token. The exit code must be `0`.

Anything written to stderr is logged for diagnostics but otherwise ignored, so her progress message belongs there. In this excerpt, `TOKEN` holds the token fetched earlier in the script:

```sh
echo "Contacting broker..." >&2
echo "$TOKEN"
exit 0
```